**Approving actions without prompts in Slack**

People who ask `@Claude` to do something in Slack aren't asked to approve permission prompts as the work proceeds, as they would be in Claude Code on their machine. Each action instead goes past Claude's permission checker, which is able to halt it. Claude Tag sessions run this way because they use auto mode, and the tool an admin has for pre-approving routine actions is called auto mode allow rules.